Copying patch text out of a chat window is how the sole developer at a beekeeping-supplies shop gets AI-written fixes into her storefront code. She then opens each pull request by hand.

Claude Managed Agents (beta) replaces both chores with two separate pieces. A `github_repository` entry in a session's `resources` mounts the repository into the session sandbox, so the agent works on the real files. The GitHub MCP server, declared in the agent's `mcp_servers` at `https://api.githubcopilot.com/mcp/`, is what the agent connects to for making pull requests. She creates the agent with the server first, then creates a session that mounts the storefront repository.

Repeat work gets quicker too. GitHub repositories are cached, so a later session on the same storefront repository starts faster.